Only the Claude API offers a developer-set thinking budget on all five supporting models: `claude-mythos-preview`, `claude-opus-4-5-20251101`, `claude-haiku-4-5-20251001`, and, as deprecated, `claude-opus-4-6` and `claude-sonnet-4-6`. All of them except Claude Mythos Preview are covered on Amazon Bedrock (bedrock-runtime), Claude Platform on AWS, Claude Models on Google Cloud (Anthropic managed or Google managed) and Microsoft Foundry (hosted on Anthropic). Claude Haiku 4.5 alone is covered on Amazon Bedrock and Microsoft Foundry (hosted on Azure). The feature is extended thinking, set with `budget_tokens` on the Messages API.